**Writing acceptance tests for a home-grown job runner**

A tester at a warehouse-labeling company has to sign off on a runner that a colleague wrote from scratch to execute an agent's jobs. She needs to know which behaviors to check.

The runner is a custom self-hosted worker for Claude Managed Agents (beta, header `managed-agents-2026-04-01`), built on the Environments Work endpoints. It takes over what the Python, TypeScript, and Go SDK workers do, so her tests should confirm that it:

- acknowledges each work item
- sends heartbeats
- downloads the agent's skills
- runs only the tool calls that the session's permission policy allows
- returns each result as a `user.tool_result` or `user.custom_tool_result` event
- stops the item at the end

One test should involve a call that the permission policy doesn't allow and verify that the worker doesn't run it. The list isn't exhaustive, so the SDK workers' source code is the reference for the rest.